An estate agent's listing tool sends room photos to Claude for descriptions. Ordinary shots go through, but whenever Oliver's photographer uploads a very wide panorama, the whole request fails with HTTP 400.

The Claude API's Messages API (`POST /v1/messages`) answers with `image_dimensions_too_large` in `error.details.error_code`. It means that the longest side of one or more images in the request exceeds the image size limit.

Oliver does not have to guess which photos are at fault. The error's `paths` lists the offending images, and `max_side_length_pixels` is the limit to meet. He scales each listed image so that neither its width nor its height exceeds `max_side_length_pixels`, or he removes the image from the request. Then he retries.